**A 400 error from a request with `budget_tokens`**

A request to Claude Sonnet 5 fails with a 400 error when it carries this setting:

```text
thinking: {type: "enabled", budget_tokens: N}
```

That shape is manual extended thinking, which Claude Sonnet 4.6 had deprecated and Claude Sonnet 5 no longer accepts. To control thinking depth on Claude Sonnet 5, a developer uses adaptive thinking, which is on by default, together with the effort parameter.